**Q: Our telemetry says `anthropic.provider` is `firstParty`, so those Claude Code sessions must be going straight to the Anthropic API and skipping our gateway. Correct?**

Not necessarily. The OpenTelemetry attribute `anthropic.provider` (Claude Code v2.1.317 or later) names the API provider, with values such as `firstParty` for the Anthropic API, `bedrock`, `vertex`, `foundry`, or `gateway` for a Claude apps gateway. However, sessions on a Claude apps gateway, or on another gateway at `ANTHROPIC_BASE_URL`, can report `firstParty` instead.

Check `anthropic.custom_base_url` to separate them from Anthropic API sessions. It is `true` when a Claude apps gateway, `ANTHROPIC_BASE_URL` or a provider's base URL variable sends requests somewhere other than the provider's own service, and `false` otherwise. It has the same version requirement and is included when available.